Record Heartbeat on Google Cloud (Anthropic managed) is called through `claude.googleapis.com`, with the project and workspace ID written into the URL ahead of the `/v1/environments/...` path. The beta endpoint maintains the lease on a Claude self-hosted environment work item. Its bearer token comes from `gcloud auth application-default print-access-token`:

```bash
curl https://claude.googleapis.com/v1/projects/$ANTHROPIC_GOOGLE_CLOUD_PROJECT/locations/global/workspaces/$ANTHROPIC_GOOGLE_CLOUD_WORKSPACE_ID/invoke/v1/environments/$ENVIRONMENT_ID/work/$WORK_ID/heartbeat \
    -X POST \
    -H 'Content-Length: 0' \
    -H 'anthropic-version: 2026-10-21' \
    -H 'anthropic-beta: managed-agents-2026-04-01' \
    -H "Authorization: Bearer $(gcloud auth application-default print-access-token)"
```